A developer at a bank's support center notices that her assistant's function lookup sometimes returns near misses. A request mentioning "SWIFT" brings back general payment functions and skips the one with that exact word in its name.

Her lookup is embedding-based tool search for Claude: Claude calls a `tool_search` tool, and her Python code matches the query to tools by meaning. The Claude Cookbook recipe "Tool search with embeddings" (November 24, 2025), which builds this pattern with the Anthropic Python SDK, `sentence-transformers` and the beta header `advanced-tool-use-2025-11-20`, suggests two ways to improve search quality.

The first is to experiment with different embedding models, for example a larger one such as `all-mpnet-base-v2`. The second is hybrid search, which combines semantic matching with keyword matching (BM25). Because her misses involve an exact term, she tries hybrid search first. Both changes are made in her own search code.